**Q: I'm new to administering Claude. Where exactly do I click to test whether the Microsoft 365 connector has the permissions it needs?**

On a Team or Enterprise plan, follow this path:

1. Go to **Organization settings > Connectors**.
2. In the **Microsoft 365** row, open the menu and choose **See details**. If tabs appear, open **Tools** or **Configuration**.
3. Select **Test permissions**.
4. Should a Microsoft sign-in window open, sign in with your work or school account.

The result you want is **All permissions approved**. That message tells you the tools listed there have the Microsoft permissions they need.